At a ticketing company, analysts formalize an idea into requirements, then designers parse those requirements back into a design, and a program manager notices details vanishing between the two teams. Anthropic's AI-native SDLC playbook describes this traditional split as one that exists for accountability but is slow and lossy. Its Stage 2: Design collapses both phases into a single prompted session. Claude takes the accepted `intent.md`, the proto-spec describing the idea, and produces a requirements and design spec saved as `spec.md`. The spec is constrained by the organization's skills, meaning its brand, security, compliance and UX policies written in a form Claude applies, and areas of concern are flagged. Policy is therefore applied while the spec is written instead of being discovered in a review weeks later.